For a museum kiosk checker, a TypeScript developer needs Claude to see the display and learn where the mouse pointer sits. He has started formatting a sentence like "the pointer is at..." by hand.

The beta computer toolset in the Claude TypeScript and Python SDKs has result types for this. In his driver, a subclass of `BetaAbstractComputerToolset20260801`, the `screenshot` and `zoom` tools return a `BetaScreenshotResult`, and Claude reads it as one image block. The `cursor_position` tool returns a `BetaComputerCursorPositionResult`, which reaches Claude as `X={x},Y={y}`. He returns the values, and the SDK builds the `tool_result`. Here `display` is his own desktop wrapper:

```typescript
protected override async screenshot(
  ctx: BetaToolsetCallContext,
  input: BetaComputerScreenshotInput
): Promise<BetaScreenshotResult> {
  return { data: await this.display.pngBase64(), mediaType: "image/png" };
}

protected override async cursor_position(
  ctx: BetaToolsetCallContext,
  input: BetaComputerCursorPositionInput
): Promise<BetaComputerCursorPositionResult> {
  const { x, y } = await this.display.cursor();
  return { x, y };
}
```